**Q: Rather than resizing every screenshot to one fixed size, can I give Claude as much visual detail as the API allows? Is it worth the effort?**

You can, with what Anthropic's May 2026 computer use guide calls the "max API fit" approach. For each image, you compute the largest resolution that fits the API's size limits while preserving the native aspect ratio of the capture, so the full pixel budget gets used. Anthropic is measured about the payoff for the Claude 4.6 family (Opus 4.6, Sonnet 4.6, Haiku 4.5) and Opus 4.7: the method is slightly more complex, and the accuracy improvement over a fixed 1280x720 is modest. It does avoid aspect ratio distortion, such as the distortion from forcing a 16:9 capture into a 4:3 display resolution.